**I'm building an embedded UI with MCP Apps and it has its own file chooser. Is the file uploads effort ignoring that case?**

It isn't. The Model Context Protocol (MCP) File Uploads Working Group lists the MCP Apps Working Group as a related group and coordinates with it, precisely because embedded app UIs may surface file pickers of their own. The stated aim is that the file input descriptor format, the schema-level declaration that an input is a file, should be reusable in that context as well. The descriptor itself is being designed around SEP-2356, which had Draft status as of the charter's 2026-10-21 revision, so it is still a proposal.